At a property-management company, a note used by the Claude Managed Agents maintenance dispatcher suddenly lists a different preferred plumber. The developer wants to know who changed it before deciding whether to restore the old text.

Managed Agents memory stores (public beta) record this on each memory version, the immutable snapshot made whenever a stored text file changes. The `created_by` field holds an actor object, and its `type` is one of three values: `session_actor`, `api_actor` or `user_actor`. Printing it for the note's history in the Python SDK shows the kind of actor behind each change:

```python
for v in client.beta.memory_stores.memory_versions.list(store.id, memory_id=mem.id):
    print(v.id, v.operation, v.created_by)
```

If a version has been redacted, which scrubs its content while keeping the audit trail, it additionally records `redacted_at` and `redacted_by`, giving the time of the redaction and who performed it.